Lucia wrote a Claude Code plugin in her spare time and wants users to know who made it and how to reach her with questions.

The `author` field in `plugin.json`, the plugin's manifest, carries those details. The plugin-dev manifest reference defines it as an object in which `name` is required and `email` and `url` are optional:

```json
{
  "author": {
    "name": "Jane Developer",
    "email": "jane@example.com",
    "url": "https://janedeveloper.com"
  }
}
```

An alternative format puts everything in one string, with the email in angle brackets and the URL in parentheses:

```json
{
  "author": "Jane Developer <jane@example.com> (https://janedeveloper.com)"
}
```

The reference lists four uses for the field: credit and attribution, contact for support or questions, marketplace display, and community recognition. Lucia picks the object form and fills in all three values, since she wants support questions to reach her.